**A user removed a scheduled shortcut in Claude in Chrome. Are the sessions it ran gone from the Compliance API?**

**Answer:** Not if they were captured. A scheduled shortcut is a saved prompt that runs on a schedule, and its runs are local sessions on the user's machine (`product_surface` `claude_in_chrome`). Once captured, such a session stays when the user deletes the shortcut or the conversation itself, although retention can still remove it later.

Capture has two exceptions for Claude Enterprise organizations. Claude in Chrome's local sessions are not captured while HIPAA readiness is enabled for the organization, or while zero data retention (ZDR) is in effect for those sessions. A session that ran under either condition won't be in the local session endpoints.